Grace, a product manager, hears that customers dislike the new onboarding flow and wants evidence she can check, both in customers' words and in numbers. Claude Tag, which puts Claude in workspace channels, can supply each, depending on which tools an admin has connected to the channel. In a customer or feedback channel with the CRM and support tools connected, Claude pulls from account notes, support tickets and feedback channels at once, and shows the messages and accounts behind every claim. In a data or metrics channel with the data warehouse connected, Claude writes the query, runs it and posts the chart with the SQL right in the thread. Grace tags Claude in the feedback channel for the complaints, then in the metrics channel for a chart of onboarding completion.